A consultant is setting up a back-office assistant for a young shop. It has little order history, its minimum prices come from house policy, and its platform has no built-in low-stock warnings. How does he make those gaps visible?

A merchant backend in Anthropic's commerce-agents repository has a place for each. In the pricing context, `min_price_basis` says whether the price floor is the item's cost or a store rule. The merchant context carries a `limitations` list for store-wide gaps such as a short order history, with a source and one clause per entry. The retail merchant example returns two: a 90-day order history and an email channel that reports no revenue. When the platform has no inventory-alert or order-issue object, the backend derives alerts and issues from stock and orders, returning only the kinds it can compute.